At an architecture firm, a lead agent delegates lighting, plumbing, and materials schedules to helper agents within one session. The developer worries that a helper will stall on a supplier-price lookup somewhere she isn't looking, and she has started writing code to relay each helper's requests upward.

Claude Managed Agents (beta) already does that relay. In a multiagent session, the server cross-posts a subagent's blocking events to the primary thread. Blocking events are tool calls that need an answer from the client, such as a custom tool call or a call that requires confirmation under a permission policy.

A helper's price lookup therefore shows up on the primary thread. Blocking calls follow the usual sequence: send a `user.tool_confirmation` when `evaluated_permission` is `ask`, and for an allowed custom tool call, run the tool and send a `user.custom_tool_result`.